The scheduling document of Claude for Manufacturing, a plugin in Anthropic's claude-plugins-official repository, states the limit plainly: "A plugin cannot schedule itself." What the plugin ships is skills, meaning markdown that shapes how Claude works, and not a running process. The document adds that nothing inside the repository can wake up at 4am, and warns that pretending otherwise is how a plant ends up believing a report is being produced when nothing is producing it.